Hannah has been searching for copies of her support team's transcripts and finds none. The Terraform output for their Anthropic workspace shows the transcript setting as `internal`, which she took to mean that the copies were kept in some default location.

That reading is mistaken. In the `anthropic_beta_workspace` data source of the Anthropic Terraform provider, `inference_data_privacy.transcripts_storage` governs copies of the Workspace's transcripts and its cases, which are Anthropic's safety findings about those transcripts. Here `internal` means no External Storage, so no copies are made. With `external`, the copies are sent to the External Storage that `external_storage_id` names. The word has a different meaning under `safeguards_storage`, where `internal` sends data to Anthropic's storage or a cloud provider's storage. A recent change may not have taken effect yet, and Terraform reads the attribute only if `betas` contains `efs-2026-10-01`.